**Q: Can I delete a section of my ai-governance-legal profile? What happens if I drop the escalation chain?**

The section stays in place. One guardrail of the `/ai-governance-legal:customize` skill, in Anthropic's claude-for-legal repository, tells Claude never to delete a section of the practice profile. When you ask to "remove" something, Claude is to set it to `[Not configured]` and explain how the plugin's behavior changes as a result.

The escalation chain is the skill's own example: "Removing your escalation chain means `/use-case-triage` will flag escalation-worthy items but won't route them to a specific person." Flagging continues, and only the routing to a named individual goes away.